Dust, a platform for building and managing enterprise AI agents, reached an average of 70% weekly active usage across its customer organizations, according to Anthropic's case study of the company. The case study credits use cases like deep research and workflow orchestration with helping Dust spread across teams and with driving that level of usage.